**Will a smaller `limit` fix an oversized transcript page?**

*Q: When a page is too big, I normally just shrink the page size. Will that clear `transcript_page_read_limit_exceeded` from the Claude Compliance API's local session messages endpoint?*

Don't count on it. Lowering `limit` is not a reliable way to avoid this 400 from `GET /v1/compliance/apps/sessions/local/{session_id}/messages`.

If the failing request used `order=desc`, the fix is to reread the session oldest first: drop `page`, omit `order` or send `order=asc`, and follow `next_page` until it is `null`. The client setting to change for that pass is the request timeout, which should be at least 5 minutes. Check your HTTP client's timeout before starting.